**Q: A colleague told me tokens from the sample JWT route in the Zoom plugin's UI Toolkit skill last two hours. Is that right, and what does the route expect as input?**

Your colleague is right. The example route in the `ui-toolkit/web` skill (Zoom plugin, anthropics/knowledge-work-plugins) sets the issued-at time `iat` to the current Unix time and the expiry `exp` two hours later. It is a `POST` handler that reads `sessionName`, `role` and `userName` from the request:

```typescript
export async function POST(request: NextRequest) {
  const { sessionName, role, userName } = await request.json();

  if (!sessionName || role === undefined) {
    return NextResponse.json({ error: 'Missing params' }, { status: 400 });
  }

  const iat = Math.floor(Date.now() / 1000);
  const exp = iat + 60 * 60 * 2; // 2 hours
```

A missing `sessionName` or an undefined `role` produces the 400 "Missing params" error. That check does not cover `userName`.